**Self-hosted environments for Claude Code cloud sessions**

A self-hosted environment is infrastructure that an organization provisions itself for Claude Code cloud sessions. When the organization routes a session there, the session runs on that infrastructure and not in the Anthropic-managed virtual machine that cloud sessions use by default. Three things then become the responsibility of the organization's deployment: isolation, egress control (limits on outbound network traffic), and git credentials.